Shipments, tracking requests, shipping lines, parties and docs each appear in the tool names of an ocean tracking plugin in the Claude marketplace. The six tools concerned are `get_shipment_details`, `list_shipments`, `list_tracking_requests`, `get_supported_shipping_lines`, `list_parties` and `search_docs`. They come with the Terminal49 plugin for Claude, which includes them alongside its container tools such as `get_container` and `track_container`.